**Session content that survives a Claude Code purge**

Wiping a computer is the way to clear it fully, such as before handing it to someone else, because several locations can still hold session content after a purge. Pasted text in `~/.claude/paste-cache/` is one of several such paths. Cowork data and the Claude Desktop data folder are others. Folders for background sessions sit in `~/.claude/jobs/`, and each is removed with `claude rm <id>` using the folder name as `<id>`, unless Claude Code refuses the deletion. None of these is covered by `claude purge`, the command in Claude Code v2.1.288 or later.